Before a quarterly tune-up of a used-car valuation assistant, the lead developer wants a short test for whether Claude's reasoning settings deserve any attention at all.

The relevant feature is thinking, the reasoning Claude does before answering, and four situations justify adjusting it on the Messages API:

- The team wants to see how Claude reached an answer. Setting `display` to `"summarized"` puts a readable summary in each thinking block.
- Hard questions, such as valuing a heavily modified truck, get shallow answers. Raising effort makes Claude think more readily and more deeply.
- Routine requests are paying for more reasoning than they need. Lowering effort addresses this.
- Long agent tasks leave users unable to tell what is happening. Thinking titles show a short status line while Claude thinks.

When none of these applies and the app shows only answers of acceptable quality and cost, the default can stay.